**Q: On a non-fillable form, I gather the research-agent pdf skill wants one box around the label and another around the blank, with no overlap. Is that so?**

That's right. In the visual analysis step for non-fillable PDFs, FORMS.md in the pdf skill of the research-agent demo (anthropics/claude-agent-sdk-demos) has Claude determine two bounding boxes for each text field: one for the label and one for the area where text is entered. It states that the two "MUST NOT INTERSECT". The entry box should include only the area where data goes, which is usually immediately to the side of, above or below its label. Size is also a requirement, since each entry box must be tall and wide enough to contain its text.